# Differences and Conditions: Two Kinds of Check in the 3-statement-model Skill

The formula reference of the 3-statement-model skill (`references/formulas.md`, in the model-builder agent plugin of Anthropic's anthropics/financial-services repository) lists eleven check formulas. Seven are subtractions that must equal 0, and four are conditions on the net operating loss (NOL) schedule.

**Checks that must equal 0**

| Check | Formula |
|---|---|
| BS Balance Check | Assets - Liabilities - Equity |
| Cash Tie-Out | BS Cash - CF Ending Cash |
| RE Roll-Forward | Prior RE + NI + SBC - Div - BS RE |
| DTA Tie-Out | NOL Schedule DTA - BS DTA |
| Equity Raise Tie-Out | ΔCommon Stock/APIC (BS) - Equity Issuance (CFF) |
| Year 0 Equity Tie-Out | Equity Raised (Year 0) - Beginning Equity (Year 1) |
| Cash Monthly vs Annual | Closing Cash (Monthly) - Closing Cash (Annual) |

Here BS is the balance sheet, CF the cash flow statement, RE retained earnings, NI net income, Div dividends, DTA the deferred tax asset, APIC additional paid-in capital and CFF cash from financing. The RE Roll-Forward adds SBC, stock-based compensation, to prior retained earnings along with net income before deducting dividends.

**Checks stated as conditions**

The NOL checks test a limit or a rule, several of them against EBT (pre-tax income).

- NOL Utilization Cap requires NOL Utilized ≤ EBT × 80%, and must be TRUE for post-2017.
- NOL Non-Negative requires Ending NOL Balance ≥ 0, and must be TRUE.
- NOL Starting Balance requires that Beginning NOL in Year 1 equals 0, and must be TRUE for a new business.
- NOL Accumulation allows the NOL to increase only when EBT < 0, since losses are what generate it.

The NOL schedule appears in both groups: its DTA is compared with the balance sheet, and its balances are tested by the four conditions.